**`thread.agent.type == "advisor"` in Claude Managed Agents**

`thread.agent.type` identifies a platform advisor thread in Claude Managed Agents (beta `managed-agents-2026-04-01`). When it equals `"advisor"`, the thread is a consultation with the stronger model named in the agent's roster, not an ordinary child thread. This check is more dependable than comparing names. With the Python SDK, where `client` is an `anthropic.Anthropic()` instance, `session` is the session and `thread_id` is the thread to test:

```python
BETAS = ["managed-agents-2026-04-01"]
thread = client.beta.sessions.threads.retrieve(thread_id, session_id=session.id, betas=BETAS)
is_advisor = thread.agent.type == "advisor"
```